The fsi-strip-profile skill, which Anthropic publishes in the investment-banking plugin of its anthropics/financial-services repository, assigns the top row of a strip profile's four-quadrant first page to two topics. Quadrant 1, at top left, is Company Overview and covers headquarters, founding, key stats and a business summary. Quadrant 2, at top right, is Business & Positioning and covers revenue drivers, products and services, competitive position and growth drivers. A strip profile is a company profile for pitch books, deal materials and client presentations.